**Egress gateway, Files API or agent identity in use?**

A Kubernetes operator of self-hosted Claude Managed Agents who relies on the Files API has more to do during an upgrade than the standard preparation. The same is true with the egress gateway, a custom sandbox image, or a dedicated database role for migrations. On Docker Compose, the features that add work are agent identity and, again, a separate role for migrations. These setups are covered by the upgrade steps for customized deployments.